**Tutorial: moving a Claude Enterprise member to the `managed` role in Python**

Suppose Jane Smith joins a data team whose permissions come from custom roles. In Claude Enterprise, a `managed` member is one whose permissions are granted through the custom roles attached to their groups, while `user` is a standard member. The Admin API can make the switch in three steps.

**Step 1: check the key's scopes.** Reading members takes `read:members`. Changing a role takes `write:members`, and a change to `managed` also takes `write:rbac_groups`.

**Step 2: find and confirm the member.** Filtering the member list by `email` is case-insensitive and accepts common variants, so `jane+hiring@example.com` would match `jane@example.com`. Once the ID is known, `retrieve` calls `GET /v1/organizations/users/{user_id}` and returns that one member.

**Step 3: update the role.** `update` calls `POST /v1/organizations/users/{user_id}`, which sets either `user` or `managed`.

```python
import anthropic

client = anthropic.Anthropic()

for match in client.organization.users.list(email="jane@example.com"):
    print(f"{match.id}: {match.email} ({match.role})")

user = client.organization.users.retrieve("user_01AbCdEfGhIjKlMnOpQrSt")
print(f"before: {user.role}")

user = client.organization.users.update("user_01AbCdEfGhIjKlMnOpQrSt", role="managed")
print(f"after: {user.role}")
```

**When step 3 returns 400.** The role printed in step 2 is the first thing to inspect. A member who is an `owner`, `membership_admin` or `primary_owner` holds an administrative role and can't be changed through this endpoint. Asking the endpoint to assign one of those three roles fails with the same status, since administrative roles are handled in claude.ai organization settings. The remaining cause lies in the organization's setup: where the identity provider manages roles, through advanced SSO or advanced SCIM provisioning, role updates return 400.